**Q: New to agents here. I ran Claude's browser actions, sent the results back, and got more actions instead of an answer. Did I break something?**

Nothing is broken; that is one of the two expected outcomes. With the browser use tool (`browser_toolset_20260801` on the Claude API), a supported model such as `claude-opus-5-6` reads what you returned, which may be page text, accessibility trees, screenshots or tab state. If it needs more, it returns further member calls (individual actions such as `left_click`), and your application runs and answers them just as in the previous round. Otherwise it returns a text response for the user. For example, after `read_page` shows a "Getting started" link, the next turn can click it. Put the run-and-answer step inside a loop.